An isolated model task can be put behind a tool in Anthropic's anthropics/commerce-agents repository, and the mechanism for it is `DelegateExtension` in `delegation.py`. Delegates are also one of six concerns, with dispatch, the failure ladder, skills, presentation and memory, that fall to `BaseToolExecutor`. Passing a call's `status` line to the host is done by `split_status`. Those last two names are found in `execution.py`, and both files belong to the shared `commerce_common` package.